**Getting current status without a routine in the On-Call Kit**

Someone who wants to know the current state before merging does not need any scheduled job in place. A question in the channel is enough, such as "@Claude what's the state of things — safe to merge?", and any channel member may ask it. Answers given on request like this require no standing routine. That guidance closes the On-Call Kit's file of paste-ready routines, `templates/routines.md`, in the GitHub repository anthropics/oncall-kit.